Whether your outside users can prompt the model for open-ended responses determines how a customer-facing product can run supported Covered Models (those requiring data retention) under Legacy zero data retention. A company with no such promptable offering may request the access from its account team or Anthropic support and accept no extra terms. The other route is to accept separate terms in the Verification Portal, which appear once the beta Enterprise Frontier Safeguards application is approved and an organization carries the **Customer use** setting. A promptable offering on this route must restrict the access to eligible customers.